**Q: Our app embeds Claude Code through the SDK and passes `managedSettings`. Can our admins have those settings included when policy is merged?**

Yes, an admin can opt them in. Claude Code 2.1.133 (May 7, 2026) introduced a key named `parentSettingsBehavior`, which accepts `'first-wins'` or `'merge'`. The `managedSettings` supplied through the SDK form what Claude Code calls the parent tier, and this key lets admins bring that tier into the policy merge. `parentSettingsBehavior` is an admin-tier key, so ask whoever manages your admin-tier settings to set it. You'll need version 2.1.133 or later.